**Onboarding Memo: What to Open, and When, for Claude API Cost Work**

Welcome to the team. You will soon run `/claude-api cost-optimize`, the workflow that lowers Claude API cost per completed task. Here is how we handle its reference material.

**Open these two first.** No savings figure gets sized until you have fetched Anthropic's platform guide "Optimizing for cost and intelligence" and the Pricing page. Both are mandatory steps.

**Do not trust the rates in your head.** Whenever an estimate needs a per-model price, read it from the Pricing page. A number recalled from an earlier project is not an acceptable input, however sure you feel about it.

**Know where the measured expectations come from.** Two Anthropic publications supply them. One is the platform guide named above. The other is the cookbook "Cost optimization on the Claude API", found at `https://platform.claude.com/cookbook/cost-optimization-cost-optimization`. It is runnable and takes the workflow from start to finish as a worked example, so it suits a first study session. Treat the published results as directional, because only validation on our own project makes a number true for us.

**Know where the reporting facts come from.** The token profile, which shows where our tokens and dollars go, relies on facts about usage and cost reports. Those come from a third publication, the Usage and Cost Analytics API docs. When you need every parameter or the complete response shape, follow the links from those docs to the API reference pages.

**Fetch the rest on demand.** The cookbook and the Usage and Cost Analytics API docs are not prerequisites for sizing. Reach for them when someone needs the full write-ups or the schemas.